**Files the Agent Proxy CA script installs**

The CA script for Claude Code's self-hosted Agent Proxy (public beta) places five files in `/etc/agent-proxy`. `interception-ca.crt`, `serving-ca.crt` and `tls.crt` get mode 644. `tls.key` and `interception-ca.pem`, which joins the interception certificate authority's key and certificate, get mode 600 and belong to `agent-proxy`. Those two files stay on the proxy's VM. Check that anything copied off the VM has no `PRIVATE KEY` text in it.

```bash
install -m 644 interception-ca.crt serving-ca.crt "$DEST"
install -m 600 -o "$OWNER" -g "$GROUP" tls.key interception-ca.pem "$DEST"
install -m 644 tls.crt "$DEST"
```

Here `DEST` is `/etc/agent-proxy` and `OWNER` is `agent-proxy`.